Someone on Claude's Free, Pro, Max, or Ultra plan who wants to connect a work account for Outlook, SharePoint, OneDrive, and Teams doesn't wait for anyone to configure anything in Claude. They do depend on their organization's Microsoft Entra Global Administrator, whose approval for the tenant (the organization in Microsoft Entra) is required on every plan. An active Microsoft 365 account in that tenant is also necessary before they can use the Microsoft 365 connector.